Midway through moving a Claude app to a newer model with `/claude-api migrate`, a team can be led into building an eval first. The order of work afterwards is fixed: settle how the eval is committed, carry out that choice, and then go back to the migration. The same order applies when the detour began in `/claude-api hillclimb`, `/claude-api cost-optimize` or `/claude-api latency-optimize`. The step that must be finished before returning is "Make it durable" in `/claude-api build-eval`.